Chatting with an AI has a limit: the scientist steers each step, and the time savings stop once the scientist leaves. Delegating an entire workflow, along with judging whether its outcome is trustworthy, gets past that limit. The payoff is a weekly field-reporting agent and a tested skill that handles part of the work as the scientist would. The Claude Academy beta course AI Fluency for Scientists covers this in "Learn to work agentically."